`call-list`, the call-planning skill in Anthropic's Small Business plugin, responds to each failed connector differently. If HubSpot is unreachable, it stops and tells the owner, because lead scoring requires CRM data. If Mail is unreachable, it skips the email-context pull and the follow-up drafts, notes "Mail not connected — email context and follow-up drafts skipped" in the output, and still runs calendar blocking. If Google Calendar is unreachable, it skips calendar blocking and notes that.